Halfway through the month, a tea merchant who earlier said he wants 1,000 orders asks how things look, adding that summer is always slow for him. In Anthropic's anthropics/commerce-agents repository, the merchant agent's `performance-insights` skill says a target stated in the conversation or held in `recall_memories` turns a summary into a pace report. That report gives the figure so far, the share of the period elapsed, and what the rest of the period must average, computed from returned figures. The agent is not to supply a target that the operator has not stated. Before calling a swing unusual, it recalls the seasonal patterns the operator has stated and says which one the swing does or does not fit. A goal or pattern stated during this flow, like the slow summer, is saved with `save_memory` so later summaries can pace against it.